Before attaching a Model Context Protocol (MCP) server to a Messages API request, check how it is reachable. Public exposure over HTTP qualifies, whether the transport is SSE or Streamable HTTP. A server that runs locally and speaks STDIO does not qualify for a direct connection. These requirements come from Claude Platform's MCP connector, which is in beta.